In the Claude Tag API (beta, limited to Claude Enterprise organizations), `403` `compliance_configuration_restricted` has two possible origins. The first is a restricted compliance configuration, such as zero data retention: an organization with one receives the error on every `POST`, so a replacement of a Bundle's repositories or plugins fails even if it only takes entries out. The second is a customer-managed encryption key (CMEK): an organization that uses one can receive the same code when a request adds to a Bundle.